**Q: Someone in standup said Claude Sonnet 4.6 is "dead" and that we have to rip it out this sprint. Is it really that urgent?**

It isn't dead. Claude Sonnet 4.6 (`claude-sonnet-4-6`), which was released on February 17, 2026, has the lifecycle status "Active (legacy)". It remains available, but it is no longer the current Sonnet model. Its retirement is set for not sooner than February 17, 2027. Read that date as the earliest possible retirement and not as a fixed shutdown day.

Your teammate does have the direction right. Claude Sonnet 5.6 is the current Sonnet model, and you should consider migrating to it. Anthropic publishes a migration guide that covers what changes when moving from Sonnet 4.6 to Sonnet 5.6.